Model support for client-side fallback (beta), the Claude SDK middleware that resends refused requests, covers five families:

- Fable: `claude-fable-5-2`, `claude-fable-5-1`, `claude-fable-5`
- Mythos: `claude-mythos-5-2`, `claude-mythos-5-1`, `claude-mythos-5`
- Opus: `claude-opus-5-6`, `claude-opus-5-5`, `claude-opus-5`
- Sonnet: `claude-sonnet-5-6`, `claude-sonnet-5-5`
- Haiku: `claude-haiku-5-5`

Fable, Mythos and Opus each contribute three models, Sonnet contributes two, and Haiku contributes one.